# Design note: product identity for a Claude Managed Agents integration

**Context.** Our research assistant, Fieldnote, runs on Claude Managed Agents (beta). This note records how we present that relationship to customers.

**Whether to mention Claude.** Nothing obliges us to. Anthropic leaves Claude branding up to the partner, and its rules come into play when a product references Claude. We have chosen to reference it, so the rules bind our copy and visuals.

**Name.** Fieldnote is an existing agent name, which makes the form "{YourAgentName} Powered by Claude" available to us. The product header will read "Fieldnote Powered by Claude".

**Rejected names.** Marketing proposed "Claude Cowork Agent" for the collaboration view and "Claude Code" for the scripting panel. Neither is permitted. The disallowed names are these four:

* "Claude Code"
* "Claude Code Agent"
* "Claude Cowork"
* "Claude Cowork Agent"

**Visuals.** An early mockup of the scripting panel copied the look of Claude Code and opened with Claude Code-branded ASCII art. Both are dropped, since partners may use neither such art nor visual elements imitating Claude Code. The panel will follow Fieldnote's design system.

**Review principle.** Fieldnote maintains its own brand. A screen fails review if it appears to be an Anthropic product, whether Claude Code, Claude Cowork or another one.

**Open questions.** Anything we cannot settle internally about branding compliance goes to Anthropic's sales team through https://www.anthropic.com/contact-sales.